When an MCP server causes trouble in a Claude Managed Agents session (beta, Claude API), the `session.error` event says which server and what kind of trouble. The server's name is in `mcp_server_name`, alongside a `message` and a `retry_status` of `retrying`, `exhausted` or `terminal`. The kind of trouble is in the error's `type`: a failure to connect appears as `mcp_connection_failed_error`, and a failure to authenticate appears as `mcp_authentication_failed_error`.